**All versions at once, with no way back: erasing a plugin**

Erasing a Claude Enterprise plugin takes its entire version history and every file with it, permanently. Members stop being served it, and reads stop returning it, as soon as the call returns. Removing only one version is not possible. Plugins from a marketplace synchronized with Git are refused with `400` and go away only by editing the repository or removing the marketplace in claude.ai. In the Python SDK:

```python
import anthropic

client = anthropic.Anthropic()
deleted_plugin = client.organization.plugins.delete("plugin_01Hq3vX8kZcN2mB7pR4tY9wL")
print(f"plugin_id: {deleted_plugin.plugin_id}")
```

The Plugins API endpoint is `DELETE /v1/organizations/plugins/{plugin_id}`, and its response has `type` `plugin_deleted` with `plugin_id` and `id`.